**Two things about plugin updates on a Claude Tag Bundle: what order do I end up with, and when do sessions notice?**

Order first. Plugins you keep stay where they already were, and new ones go after them in the order you sent. If a Bundle holds A and B and you send C, B, D, A, the result is A, B, C, D. An update therefore can't reorder plugins.

As for timing, sessions that start after the update use the new list. A session that is still running doesn't gain an added plugin, and it might keep one you removed. This applies to Update Bundle Plugins in the beta Claude Tag API, available to Claude Enterprise organizations only.